A plain `foreach` was the first thing that a subtitle-studio developer reached for when trying to walk through all of the studio's Claude message batches in C#. Auto-pagination in the Anthropic C# SDK calls for a different loop. `page.Paginate()` returns an `IAsyncEnumerable`, .NET's asynchronous sequence type, and that is consumed with `await foreach`.

```csharp
using System;

var page = await client.Messages.Batches.List(parameters);
await foreach (var item in page.Paginate())
{
    Console.WriteLine(item);
}
```

Here `client` is an `AnthropicClient` and `parameters` holds the parameters for the list request. The awaited `List` call returns a page. `Paginate` then yields results across all pages and automatically fetches further pages as the loop needs them, so the studio's tool needs no code of its own for requesting the next page.